Ingrid edits a colleague's newsletter and has been typing her feedback in capital letters right inside the paragraphs, which someone then has to clean out. Comments in Claude Docs keep her notes beside the text, and one shortcut starts them. She selects the sentence she wants to discuss and presses Cmd+Option+M on a Mac, or Ctrl+Alt+M on Windows, to comment on the selection. The same shortcut has a second use: when there is already a comment at the cursor, it opens that comment, so she can read what the author wrote there. When she is finished with it, Escape closes the comment on both Mac and Windows.